**I assumed the Zoho Mail MCP connector only reads messages and can't touch folders or contacts. Is that correct?**

No, its scope is wider than reading. The Zoho Mail MCP connector, listed in the Claude marketplace on claude.com, lets AI assistants work with email and mailbox data through natural language. Its listing names four kinds of action: searching, reading, organizing and managing. Those actions apply to emails, folders, contacts and related mail activities. Folders and contacts are therefore within what the connector covers, alongside the messages themselves, and organizing and managing sit next to search and read in the description of what it can do.